**During a migration window we want a contractor role to be unable to change any session on Claude Platform on AWS. How short can the deny list be?**

Four IAM actions cover every write route under `/v1/sessions`, so the policy has to deny all of them:

```text
aws-external-anthropic:CreateSession
aws-external-anthropic:UpdateSession
aws-external-anthropic:ArchiveSession
aws-external-anthropic:DeleteSession
```

Don't drop `UpdateSession`, because it authorizes sending events, changing session resources and archiving threads. One path stays open even with all four denied. If the role also holds `ProcessEnvironmentWork`, the action used by self-hosted sandbox workers to process environment work items, it can still stop a session that runs in a self-hosted environment. Check whether the contractor role has that action as well.